Custom UI mode in the Zoom Meeting SDK for Windows leaves the app with zero video rendering to do. The Zoom plugin for Claude spells out what is absent from the app's side: no `WM_PAINT`, no GDI calls and no `BitBlt`. Although the app owns the meeting window and its layout in this mode, the SDK handles 100% of video drawing internally.